A developer of a real-estate listing writer has decoded the service's identity token and is staring at four values, unsure which one blocks access to the Claude API. The token is a JWT-SVID from Idira Secure Workload Access, and Workload Identity Federation exchanges it for an Anthropic access token. The expected values are:

| Field | Expected value |
| --- | --- |
| `iss` | The issuer URL that was registered |
| `sub` | The SPIFFE ID that the federation rule matches |
| `aud` | Contains `https://api.anthropic.com` |
| lifetime (`exp - iat`) | `3600` seconds or less, unless the issuer's maximum was raised |

In this case the Anthropic address is missing from `aud`, so the service must request its JWT-SVID with the Anthropic audience. With the `spiffe` Python library's `JwtSource`, that looks like this:

```python
from spiffe import JwtSource

with JwtSource() as source:
    svid = source.fetch_svid(audience={"https://api.anthropic.com"})
```